**How new versions of a local MCP package reach users**

After a locally running Model Context Protocol (MCP) server has been installed in Claude Desktop as a package, later versions of that package still have to get to the people using it. For desktop extensions, the name for these installable packages, the channel that distributes updates directly is the extension marketplace.